**How to handle quiet deals in a crm-autopilot standing run**

Standing mode is the scheduled sweep of crm-autopilot, a skill in Anthropic's small-business plugin. These are its instructions to Claude for deals that have stalled.

**Identify the quiet deals.** A deal counts as quiet under either of two conditions: it has had no activity in 14 or more days, or its close date has passed and it is still open.

**Rank them by what is at stake.** Value comes first, and length of silence comes second. The skill's reasoning is that an owner will act on three quiet deals and ignore a list of twenty.

**Draft the next touch.** A flag alone is not enough. In the skill's words, "A flag creates work. A draft removes it." Each draft draws on the last exchange, what was promised and what was left open. The generic "Following up on our conversation" converts poorly, according to the skill. Claude reads the shared voice profile so that drafts sound like the owner, and every draft waits for approval.

**Surface deals with gaps in the next-step queue.** The queue rests on the rule that every open deal needs three things: an owner, a next action and a date. Deals missing any of them are the ones that quietly die, and the skill says that surfacing them is most of the value in a standing run. Its sample output is short:

```
No next step set — these are the ones that go quiet:
  Fairmount Commercial   USD 9,400   last activity Jul 11
  Delta Park             USD 22,000  last activity Jul 19
```

The skill notes that the owner can fix both of these deals in a minute.